**Q: A colleague told me the Legal Hold agent in Claude for Legal can release a hold as well as issue one, and that subpoenas have their own agent. True?**

Your colleague is right on both points. In the `litigation-legal` plugin of Anthropic's Claude for Legal, Legal Hold has four functions: it issues, refreshes, releases or reports on legal holds. A separate agent, Subpoena Triage, classifies a new subpoena, scopes it and plans compliance with it.

```
/litigation-legal:legal-hold
/litigation-legal:subpoena-triage
```

Every output from these plugins is a draft for attorney review, and the plugins are built with explicit gates before anything is filed, sent or relied on.